A hiring manager at a manufacturer reuses an executive's offer as the starting point for a junior buyer, leaving in a clause against working for competitors. The HR partner is not sure junior staff are supposed to have that clause at all.

The hiring-review skill, part of the employment-legal plugin in Anthropic's claude-for-legal repository, puts that question first. It tells Claude to consult the company's restrictive covenant policy in `~/.claude/plugins/config/claude-for-legal/employment-legal/CLAUDE.md` and ask, "does this hire even get one?" The skill points out that some companies use covenants selectively.

The order is fixed. Claude is to apply the house policy first and only then research the overlays from the jurisdiction, meaning the rules of the place where the employee works. For the junior buyer, the company's own policy is examined before the state's enforceability rules.